**Users see tool activity before any greeting or plan**

*I thought Claude always announces its plan before acting. In our data-migration assistant on Claude Fable 5.2, the first thing in the transcript is sometimes a tool call. Bug?*

That's a known tendency of Claude Fable 5.2 and not a fault in your integration: the model might make its first tool call without saying what it is about to do. Prompt it to write an opening line. Wording along these lines fits your case:

```text
Before your first tool call, write one line telling the user what you are about to do.
```

Claude Fable 5.2 also sometimes writes few progress updates over long runs of tool calls, so ask for regular updates in the same prompt.